**How to get started with the Belvo MCP connector in Claude**

Belvo MCP, listed in the Claude marketplace under the tagline "Understand your finances on your own terms," lets Claude use your own financial information when you ask about your money. Setup has two steps, and Belvo's listing says that connecting takes minutes.

1. **Add Belvo as a connector in Claude.** The listing at claude.com/marketplace/plugins/belvo has an "Add to Claude" link.
2. **Link your first data source.** The choice of what to connect is yours.

Once a data source is linked, you can ask Claude about your financial life and get answers that draw on that data.

**What access you are granting.** Belvo describes the access in its listing this way: "Belvo reads your data and can refresh your connections, but never moves money or changes your accounts." By that account, reading data and refreshing connections are within the connector's reach, while moving money and altering accounts are not.

**How to leave.** You can disconnect anytime, according to the listing, which puts this under the heading "You're in control."

**What comes with the connector.** Belvo MCP has 19 tools. Sixteen of them carry a prefix that places them in a family: fiscal, IMSS, INSS or open finance. The remaining three have no such prefix:

- `get_connection_link`
- `list_connections`
- `list_products`